**Scoping estimate: does a document-review app on Claude need any beta code in C#?**

A team planning a document-review tool on the Claude API asked whether it would have to import `Anthropic.Models.Beta.Messages`, the namespace that goes with `client.Beta.Messages.*` in the Anthropic C# SDK. Each requirement was checked in turn.

**Reading images and citing passages.** Vision, citations and search results all run on `client.Messages.*` with non-beta types. The same holds for system messages inserted mid-conversation and for access to request and response headers.

**Associating requests with a reviewer.** User profiles are non-beta. The app creates a profile with `client.UserProfiles.Create(...)` and passes the returned id as `UserProfileID` on `MessageCreateParams`. An admin page can fetch one profile with `client.UserProfiles.Retrieve(id)` or list them with `client.UserProfiles.List()`.

**Investigating cache behavior.** Cache diagnostics is non-beta and is configured through the `Diagnostics` property. The types that accompany it are `CacheControlEphemeral` and `ContentBlockParam`. With the two ids already held in variables, the request looks like this:

```csharp
var message = await client.Messages.Create(new MessageCreateParams
{
    Model = "claude-opus-5-6",
    MaxTokens = 1024,
    UserProfileID = profileId,
    Diagnostics = new() { PreviousMessageID = previousMessageId },
    Messages = [ new UserMessageParam { Content = "Review the next clause." } ],
});
```

**Producing a downloadable summary file.** Agent Skills is non-beta as well. The request pairs the `CodeExecutionTool20260521` tool with a `ContainerParams` that sets `Skills = [new SkillParams { ... }]`. The app then calls `client.Files.Download(fileId)` and reads the output with `ReadAsStream()` on that response.

**Result.** All four requirements are met without `client.Beta.Messages.*`, so message requests use `Anthropic.Models.Messages`, and the Files API types come from `Anthropic.Models.Files`.